**Parsing an effective settings response**

Code that reads an organization's effective settings from the Claude Compliance API finds them in the `settings` array, where an item may be a Boolean, an Integer, a String or one of 11 more types. Next to that array sit a string `organization_id`, an array of objects named `api_keys`, and an optional `type` whose default value is `"effective_organization_settings"`. Together these four fields make up the `SettingRetrieveResponse` object sent back by:

```
GET /v1/compliance/organizations/{organization_id}/settings
```